**Q: Can I just post a link to my Claude plugin in our team channel so everyone can grab it?**

You can post a link, but it won't grant access to anyone new. On Team and Enterprise plans with plugin sharing turned on, the plugin's Share dialog has a "Copy link" button. That link opens the plugin only for people you have already shared it with. Anyone else who clicks it gets a message saying the plugin isn't available.

So share first and send the link second: in Customize > Plugins, click "..." next to the plugin you uploaded or created, select "Share," and add specific people or, on Enterprise plans, a group.